Marisa maintains an automated test harness for an online furniture store. While reading logs of browser actions, she sees two different ways of moving down a product page and wants to know which one fits which job.

The `browser` toolset in the beta Messages API of the Claude platform has two separate scrolling actions, and each accepts a different kind of target. `scroll` scrolls at a position in the viewport, the visible area of the page, and its `target` must be a coordinate target. `scroll_to` brings a particular element into view and takes an element-reference target instead.

To move down from a point on screen, the `scroll` input looks like this:

```json
{"scroll_direction": "down", "target": {"type": "coordinate", "x": 600, "y": 400}}
```

To bring a known button into view, the `scroll_to` input looks like this:

```json
{"target": {"type": "ref", "ref": "ref_7"}}
```